**The `get_current_time` example in SEP-1613**

`get_current_time` is the sample tool that SEP-1613 (created 2025-10-06) uses to show a Model Context Protocol (MCP) tool with no parameters:

```json
{
  "name": "get_current_time",
  "description": "Returns the current server time",
  "inputSchema": {
    "type": "object",
    "additionalProperties": false
  }
}
```

Its `inputSchema` accepts only an empty object. No `$schema` field appears, so under the proposal the schema follows JSON Schema 2020-12, the default dialect. SEP-1613 is a Final historical record, and the current MCP specification holds today's requirements.